**Which tools a Claude Tag routine uses**

A routine in Claude Tag, which is recurring work Claude runs on a schedule, runs with the tools connected to its channel. Because of that access, a routine can compare sources and post only what needs someone's attention. For example, it can read an onboarding tracker alongside yesterday's conversation in the channel and report the items that the conversation says have slipped while the tracker still shows them on time.